**Plugin workflows in Claude Code**

A plugin workflow is a Claude Code dynamic workflow, a script orchestrating many subagents, that ships inside a plugin so it can be shared across teams or repositories. Put the script in a `workflows/` directory at the plugin root, or point to a different location with the `workflows` manifest field. The command is namespaced by the plugin name. A plugin called `acme-tools` with a script whose `meta.name` is `release-audit` runs as:

```text
/acme-tools:release-audit
```